`upcoming_runs_at` is a read-only list of strings at `items.schedule.cron.upcoming_runs_at` in the `anthropic_beta_deployments` data source of the Anthropic Terraform provider. It holds up to 5 timestamps of upcoming cron occurrences. The list is non-empty for active deployments and for paused ones, where it reflects what the schedule would do if unpaused. Once the deployment is archived, meaning `archived_at` is set, the list is empty.